Trading a few points of score for a quicker, cheaper agent run can be done with prompt text on the Claude Platform. Each request reports how long the task has been running, and a statement that time matters goes in the system prompt or the first `user` message. Claude Opus 5.5 at `medium` effort lost 4.1 points of average DRACO score this way in Anthropic's test, so try it on your own tasks first. This pair of changes is the elapsed-time lever.